`SDKTaskUpdatedMessage` reports that the state of a background task has changed, for example when it moves from `running` to `completed`. In the TypeScript Agent SDK it is a message with `type: "system"` and `subtype: "task_updated"`. The changes come in a `patch` object, which the host application merges into its own local map of tasks, using `task_id` as the key.

```typescript
const tasks = new Map<string, object>();

if (message.type === "system" && message.subtype === "task_updated") {
  tasks.set(message.task_id, { ...tasks.get(message.task_id), ...message.patch });
}
```